**Showing Claude's reasoning in a side panel**

*Hello! I'm building a tutoring app in TypeScript and would love a panel beside the answer showing what Claude thought about. What do I ask the Claude API for?*

Opt in through the `display` field of the `thinking` parameter:

```typescript
const stream = client.messages.stream({
  model: "claude-opus-5-6",
  max_tokens: 64000,
  thinking: { type: "adaptive", display: "summarized" },
  messages: [{ role: "user", content: "Solve this geometry puzzle" }],
});
```

The opt-in is needed because the default is omitted, meaning empty thinking text, on Fable 5/5.1/5.2, Mythos 5/5.1/5.2, Opus 4.7 and later, and Sonnet 5 and later. With `display: "summarized"`, read the summary from `event.delta.thinking` on `thinking_delta` events and feed it to your panel. On Claude Opus 5.6 and Claude Sonnet 5.6, each summary appears only once its thinking block finishes.